Interpreting the limit (`amount`) and the spend so far (`period_to_date_spend`) in a Claude API spend summary takes two more pieces of information: the unit and the time span. The unit comes from the organization's billing currency, given as an ISO 4217 code, and applies to both numbers. The time span is the period that the row's limit and spend cover. On the beta organization API's `BetaSpendSummary` object, these are the `currency` and `period` fields.